`.outputConfig(ContactInfo.class)` is the builder step that makes a Claude Java SDK request ask for JSON outputs, Claude's schema-following response format. `build()` then returns `StructuredMessageCreateParams<ContactInfo>`, and sending it gives a `StructuredMessage<ContactInfo>`. Create the client with `AnthropicOkHttpClient.fromEnv()`, and declare `ContactInfo` top-level or as a `static` nested class.

```java
static class ContactInfo {
    public String name;
    public String email;
}

void main() {
    AnthropicClient client = AnthropicOkHttpClient.fromEnv();

    StructuredMessageCreateParams<ContactInfo> params = MessageCreateParams.builder()
        .model(Model.CLAUDE_OPUS_5_6)
        .maxTokens(1024)
        .addUserMessage("Extract the contact: John Smith, john@example.com")
        .outputConfig(ContactInfo.class)
        .build();

    StructuredMessage<ContactInfo> response = client.messages().create(params);
}
```